**My Claude desktop driver raises a configuration error at construction. I only overrode `execute`. Why?**

Overriding `execute` counts as implementing all three keyboard tools: `type`, `key`, and `hold_key`. In the beta computer toolset of the Claude Python and TypeScript SDKs, a subclass of `BetaAbstractComputerToolset20260801` that implements any of these gets a configuration error from the constructor unless one of two things is true. Either you pass a `confirm` callable, which approves or refuses calls, or you turn those tools off with `configs`.

Here is the first fix in Python, where `MyDesktop` is your subclass, `display` is your desktop wrapper, and `ask_user()` is your function that asks a person:

```python
desktop = MyDesktop(
    display,
    confirm=lambda context: ask_user(f'Allow the "{context.member}" tool?'),
)
```